Amazon Bedrock is the one platform where Claude Fable 5.2 and Claude Mythos 5.2 don't reject the `computer_20251124` computer use tool. Code that worked with that version on Bedrock therefore breaks on Claude Models on Google Cloud (Anthropic managed), where Claude Opus 5.6 and Claude Sonnet 5.6 refuse it as well. Computer use itself works on the Anthropic-managed platform, though its other accepted tool versions haven't been verified. The replacement to send is `computer_toolset_20260801`.